**`claude-lock.json` in the Sentry triage quickstart**

`claude-lock.json` holds the IDs of the resources that `ant apply` creates for the Sentry triage quickstart (`managed-agents/sentry` in anthropics/claude-quickstarts): the agent, the environment and the vault. `deploy.py`, the script that schedules the Claude Managed Agent, reads those IDs from the file. The quickstart repository ignores `claude-lock.json`, since every reader creates their own resources. For a project of one's own, the quickstart's advice is to commit it.